In a codebase that runs to hundreds of thousands of lines, a critical bottleneck can sit somewhere unexpected and be missed on the first pass. That risk, along with the need for deep familiarity with the code, is the drawback Anthropic attaches to reviewing algorithms by hand: hunting for nested loops, inefficient data structures and redundant operations, working out time complexity, and swapping out brute-force solutions. The assessment comes from "Optimize code performance quickly," published on claude.com on October 6, 2025.